The `computer_20251124` tool version works with Claude Opus 5.5 and Claude Sonnet 5.5 on Amazon Bedrock, but Claude Opus 5.6 on Amazon Bedrock answers it with a 400 error. Migrating that computer use code takes three steps. Declare the `computer_toolset_20260801` toolset, stop sending the earlier version's beta header, and update the agent loop. The toolset entry has no `name` or display dimensions:

```python
tools=[{"type": "computer_toolset_20260801"}]
```